A paralegal at a manufacturing company has a long board deck and a one-page agenda. He wants to know what will be pulled out of them when the meeting record is drafted.

The board-minutes skill, part of the corporate-legal plugin in Anthropic's claude-for-legal repository, has Claude extract four things from the agenda and slides. The first is the agenda items, in order. The second is any proposed resolutions. The third is any exhibits referenced, such as management presentations, financial reports, legal memos and valuations. The fourth is any votes expected.

Proposed resolutions are found by their wording. The skill tells Claude to look for board approval language: "approve," "authorize," "ratify," "adopt" and "elect." A slide in the paralegal's deck asking the board to "ratify" an earlier action would therefore be picked up as a proposed resolution.